Marcus, new to an immigration clinic, receives a memo full of bracketed text and assumes he should clear the brackets out before handing it in.

The first thing in the document tells him otherwise. The output template of the memo skill, part of the legal-clinic plugin in Anthropic's claude-for-legal repository, opens with this banner:

```
AI-ASSISTED SCAFFOLD — THE ANALYSIS IS YOURS TO WRITE
Every [RESEARCH NEEDED] and [STUDENT ANALYSIS] block is a prompt, not
a placeholder to delete. The thinking happens when you fill them in.
```

A `[RESEARCH NEEDED]` block states the law the student has to find, and a `[STUDENT ANALYSIS]` block lists the facts the student must apply the rule to. Marcus's job is to answer each one. The skill builds the structure of the memo and leaves the reasoning to him.